**Id or ID?**

Capitalization of the suffix separates Java from PHP in Anthropic's SDKs: Java writes `claudeProjectId` and `projectId`, and PHP writes `claudeProjectID` and `projectID`, although both share `projectName` and `timeBucketWidth`. C# and Go capitalize the first letter throughout, giving `ClaudeProjectID`, `ProjectID`, `ProjectName`, `TimeBucketWidth`, `Amount`, `Usage` and `Cost`. These are the SDK forms of the Analytics API fields `claude_project_id`, `project_id`, `project_name`, `time_bucket_width`, `amount`, `usage` and `cost`, used in the beta Claude Enterprise reports by project and project tag.